**Standardizing recurring questions to an agent**

If the users of a Claude Agent SDK agent keep asking the same kind of question, each of them ends up typing a complex prompt repeatedly. Writing that prompt once, vetting it, and letting everyone invoke it by a short name makes the requests more consistent and standardized. The feature for this job is the custom slash command, a predefined template triggered with shorthand syntax like `/budget-impact`.